**Where to put `additionalDirectories`: shared or personal**

Claude Code's `additionalDirectories` setting, which opens directories outside the working directory to Claude, can live in a shared file or a personal one. Commit it to `.claude/settings.json` when it lists sibling directories that everyone working in that area needs. Put it in `.claude/settings.local.json` when the selection is your own. For a personal choice or one-off access, you can also skip settings and pass `--add-dir` when you launch Claude Code.